**I assumed the subagents in a Claude Cowork plugin just share Claude's context and permissions. Is that how they work?**

That assumption is mistaken. Subagents in a Claude Cowork plugin are purpose-built assistants for specific kinds of work, and each one runs in its own context window. Every subagent also has a custom system prompt, access to specific tools, and permissions that are independent. A plugin, the installable package built around a particular job, can include subagents together with skills (step-by-step playbooks) and connectors (MCP integrations), in any combination.